The support command center is a scenario in the macOS Video SDK reference of the Zoom plugin, a partner-built Claude plugin stored in the anthropics/knowledge-work-plugins GitHub repository. It appears third in a list of five. The scenario describes a desktop app for agents that handles high-volume escalation sessions, and the app integrates with internal case/ticket panels.